A spreadsheet that multiplies base input price by 10% gets prompt cache reads right for Claude Opus 4.7 but overstates them for eight other models. With an $8 base input price per million tokens, Claude Fable 5.2 reads at 2.5%, or $0.20; Claude Mythos 5.2, Claude Fable 5.1, and Claude Mythos 5.1 share that percentage. With a $4 base, Claude Opus 5.6 reads at 5%, also $0.20; Claude Opus 5.5, Claude Sonnet 5.6, and Claude Sonnet 5.5 use 5% too. The value to look up per model is the cache read rate.